Jonas runs an agent session with several threads, each calling a tool that queries a slow inventory system. His timing logs show the calls lined up one after another, even though they come from different threads.

That is the default in the Anthropic Python SDK, where these calls run one at a time. Version 2.16.0 (2026-12-01) added `max_concurrent_calls` to the session tool runner and to the environment worker. With a value above 1, the calls of different session threads run concurrently, and `None` means no limit.

| Setting | Behavior |
|---|---|
| not set | one call at a time |
| `max_concurrent_calls=4` | concurrent across session threads |
| `max_concurrent_calls=None` | concurrent, with no limit |

Upgrading alone changes nothing, so Jonas sets the option himself. He picks 4 rather than `None` to avoid flooding the inventory system.